**Q: Every time I tweak my plugin's `SKILL.md` I quit Claude Code and start it again with the flag. Surely there's a faster loop?**

There is. When you edit a plugin's files during a Claude Code session, run `/reload-plugins` in that session to load the changes. A typical loop begins by starting Claude Code with the plugin loaded from its directory:

```bash
claude --plugin-dir ./my-first-plugin
```

Edit a file such as `my-first-plugin/skills/hello/SKILL.md`, then return to the session and type:

```text
/reload-plugins
```

After the reload, run the skill again with `/my-first-plugin:hello` to try the new version. The `--plugin-dir` flag loads a plugin for one session only, so include it again whenever you start a fresh session.